**Keeping work saved in the old Claude Science app**

Losing access to the standalone Claude Science desktop app does not mean losing what was saved in it. Anthropic closed the app, with access ending December 16, 2026, or January 8, 2027 for Enterprise, but the end of access doesn't delete saved work. A researcher who wants to carry that work into Claude, where Claude Science now lives, adds it by visiting claude.ai/move-claude-science.